**I assumed Claude's prompt cache was fuzzy, so two nearly identical prompts would share an entry. Am I wrong?**

Yes. Prompt caching in the Claude API is a prefix match, not a similarity match. The prefix is the leading part of the request, and any byte change anywhere in it invalidates everything that comes after that change. "Nearly identical" doesn't count, because one different character is a byte change.

Suppose your TypeScript code writes `Date.now()` into the first line of the system prompt, above a long reference document. That line differs from call to call, so the document below it is invalidated as well, even though its text never changed. You can check for this through `response.usage.cache_read_input_tokens`: if it stays at zero across requests whose prefix you believe is identical, something in the prefix is varying.